Ingrid's mobile app lives in one folder and its shared library in another, under her home directory. She needs her coding assistant to work in both, and she wants its shell commands to stay put in one directory.

Claude Code 1.0.18 supplied the tools for this. The `--add-dir` CLI argument specifies additional working directories, which covers the library folder. The environment variable `CLAUDE_BASH_MAINTAIN_PROJECT_WORKING_DIR` freezes the working directory for bash commands. The same release also added streaming input support without requiring the `-p` flag.

One convenience arrived later. Version 1.0.42 added tilde (`~`) expansion to the `/add-dir` command, the slash command typed inside Claude Code. From that release, Ingrid could write the library's path starting with `~` when using `/add-dir`.